**Call concurrency: permitted, not promised**

Concurrency of calls under async tools in Claude Managed Agents (beta) is allowed but never assured. Calls can run at the same time, and this holds even when they change the same files. The API doesn't guarantee that any two calls overlap, though, so a given pair might run together or might run one after the other.